A hobbyist built a chess-training web app with a small back end, and it lives at an address on her hosting provider's shared domain. She wants anyone with a Claude account to log in. Before she publishes her OAuth app for Sign in with Claude (currently in beta), that address has to change: the app's homepage must be on a domain of her own, and a hosting service's shared domain doesn't qualify.

After moving the homepage to a domain she owns, she sets it in the Claude Console, either in the **Prove your domain** step of the checklist on the app's page or on the **Appearance** tab. She also confirms that she can edit that domain's DNS records, since publishing can ask for a record proving control. That access is unnecessary only when her organization has already proven the domain.